**Which thinking entries point at your own code**

Responsibility falls on you when the content ahead of a preserved thinking block no longer matches what the block recorded. The Claude API may drop the block, logging type `thinking_dropped`. On some models, and only with `prefix_mismatch_behavior` left unset, the block instead reaches Claude as is and gets billed, logged as `thinking_mismatch_allowed`. Either way, the `input_transformations` entry, returned under the `thinking-binding-controls-2026-08-01` beta header, has the reason `prefix_binding_mismatch`.